**Fitting a measured latency search into a small budget**

A measured latency search tests many speed changes to a Claude API workload on an eval, and it can be fitted to a small budget in two ways. It opens with whatever makes later runs cheaper, such as caching where input tokens dominate the cost of a run. It also shrinks the slice of tasks when needed. The side-by-side baseline, meaning the current setup run interleaved with the candidates over the same tasks, is never dropped.